Claude Code in auto mode was tested against prompt injection in independent evaluation, and Anthropic reports that neither Anthropic nor external red teams were able to demonstrate a successful attack. Anthropic pairs this result with a warning that auto mode, in which safeguards check higher-risk actions before they run, relies on classification systems and does not eliminate risk.